# Clearance grants and programs in the Compliance API activity feed

The Claude Compliance API lists a tenant's activities at `GET /v1/compliance/activities`. Four activity types in that feed describe workspace clearance. They divide along two lines: whether the subject is a grant request or a program assignment, and whether the record was set or cleared.

| Activity type | Event | Own fields |
|---|---|---|
| `platform_clearance_workspace_grant_request_set` | A clearance grant request was created or updated | `grant_type`, `workspace_id`, `opt_decision` |
| `platform_clearance_workspace_grant_request_cleared` | A clearance grant request was removed | `grant_type`, `workspace_id` |
| `platform_clearance_workspace_program_request_set` | A clearance program assignment was created or updated | `program_slug`, `workspace_id`, `opt_decision` |
| `platform_clearance_workspace_program_request_cleared` | A clearance program assignment was removed | `program_slug`, `workspace_id` |

The two grant activities name their subject with `grant_type`, the clearance grant type. The two program activities use `program_slug`, the clearance program's identifier. In all four, `workspace_id` is the tagged ID of the workspace concerned.

Only the "set" activities carry `opt_decision`, which states whether the workspace is opted in or out of the grant or program. Its value is one of `"opt_in"`, `"opt_out"` or `"unspecified"`.

An opt-out and a removal are therefore separate records. A workspace that is opted out appears as a "set" activity with `opt_decision` equal to `"opt_out"`, while a removed request or assignment appears as a "cleared" activity, which has no `opt_decision` field. One "set" type also covers both creation and later updates, so the type alone does not tell the first request from a changed one.